While Claude Code helps her port a game's physics module, Aiko keeps hitting small questions that have little to do with the port, such as what an unfamiliar compiler flag means. She has been opening a second window to look these up, because she doesn't want tangents piling up in a long working conversation.

The `/btw` command in Claude Code is made for this. It asks a quick side question without adding it to the main conversation and without consuming context. Context here means the context window, the total text the model can hold at once; when it fills up, older content gets compacted or dropped. By asking about the compiler flag through `/btw`, Aiko gets her answer inside Claude Code and leaves that space for the physics code.